**`defaultEnabled` in a Claude Code marketplace plugin entry**

`defaultEnabled` is a boolean in a plugin entry of a Claude Code `marketplace.json`, and its default is `true`. It decides whether the plugin starts enabled when the user hasn't set that plugin in `enabledPlugins`. If the plugin's own manifest, `plugin.json`, also sets the field, the entry's value takes precedence. This entry fragment makes the plugin start disabled:

```json
"name": "my-plugin",
"defaultEnabled": false
```